Since switching on live previews, a subtitle-export tool sometimes saves files that stop partway through a film. Its Python manual loop has Claude Opus 5.6 pass subtitles to a tool defined with `"eager_input_streaming": True`, which streams tool input as it is generated.

That setting shifts a duty onto the client: with eager input streaming, the Claude API server no longer validates the tool input. The Python SDK's tolerant parser can then deliver incomplete data in two ways. Truncated input comes back as a partial object, and the sign is the stop reason. Malformed JSON can come back as a silently truncated object, which only the application's own validation catches.

```python
response = stream.get_final_message()
if response.stop_reason == "max_tokens":
    ...  # tool input may be partial; do not run the tool
```

After that check, the exporter validates the parsed input before running the tool. JSON that cannot be parsed at all raises `ValueError` instead.